**The `betas` argument for per-message effort (Python SDK)**

`betas` is the argument of `client.beta.messages.create` that opts a Python request in to per-message effort, the Claude API beta for changing effort mid-conversation on select models. Its value is `["mid-conversation-output-config-2026-07-01"]`. The top-level `output_config` keeps its earlier level, and the change is a `system` entry in `messages`.

```python
client = anthropic.Anthropic()

response = client.beta.messages.create(
    model="claude-opus-5-6",
    max_tokens=4096,
    output_config={"effort": "high"},
    messages=[
        {"role": "user", "content": "Compare two ways to shard an orders table."},
        {"role": "assistant", "content": "Shard by customer ID or by order date."},
        {"role": "system", "content": [], "output_config": {"effort": "low"}},
        {"role": "user", "content": "List just the two names."},
    ],
    betas=["mid-conversation-output-config-2026-07-01"],
)
```